**A pairing conversation about the one-line fix**

Two engineers were looking at a script that runs in a `limited` cloud sandbox in Claude Managed Agents (beta). It called the Claude API with a contractor's key, and that call was on their list to move.

"We could put our own key in its place," Devin said. "The session runs in our organization, so the key would match."

Mara declined. An API key or access token from the session's organization is not a substitute, she explained, because the agent's tool settings, approvals and budget do not apply to calls that sandbox code makes with it.

"Then we add the contractor as a trusted organization, so that their key works in our sandboxes."

"Those controls don't cover that path either," she said. "The calls would also follow the contractor's data retention, encryption and region settings. And malicious code in a sandbox can send our data to any organization we trust."

Devin asked what the script was for. The agent read its output before choosing the next action. A call whose result the agent needs mid-session, Mara said, belongs in a custom tool: their application runs it outside the sandbox, keeps it narrow and checks its input.

A second script handed work from one agent to another. Devin suggested multiagent orchestration, and Mara named its two conditions. The agents must be able to run in the session's organization, and they must be able to safely share a single sandbox with its files and its vault credentials. Both agents were theirs and already worked on the same files with the same credentials, so it fit. Had either condition failed, they would have chosen another route, such as a custom tool or their own servers.